Lena, counsel at a logistics company, logs a lawsuit served yesterday and realizes nobody has told staff to preserve their emails. She asks whether finishing the intake will send that notice out.

It will not. The `/matter-intake` skill in the litigation-legal plugin, from Anthropic's claude-for-legal repository, does not issue the legal hold, the instruction to preserve documents. It flags the hold if it is missing, and the user issues it.

During intake the skill asks whether a hold has been issued. If the answer is no and litigation is active or reasonably anticipated, it tells Claude to flag the gap urgently and to offer to run a separate command after intake completes:

```
/litigation-legal:legal-hold [slug] --issue
```

Here `[slug]` is the matter's lowercase, hyphenated identifier. Issuing the hold remains Lena's action.